**Auditing MCP server names before an upgrade**

*We register about a dozen servers through the MCP connector, with names picked by different teams. Claude Opus 5.5 takes them all. Which ones need a look for Claude Opus 5.6?*

Sort them into two groups. Short names made of ASCII letters, digits, hyphens, and underscores need no change. Every other name should be tested against Claude Opus 5.6, and the server renamed if the API rejects it.

Acceptance on Claude Opus 5.5 is no guarantee, because Claude Opus 5.6 returns a 400 error for some names that the older model allows. One known failure is `localhost:8080`, which is rejected because it contains a colon. Renames that change your tools belong in new conversations.